`transcripts_storage` is one of two storage fields in the Admin API attach request for customer-owned storage under Enterprise Frontier Safeguards (EFS, in beta) on Claude Platform; the other is `safeguards_storage`. When Anthropic refuses the bucket given in `transcripts_storage`, the request returns a 400 error, and a failed check changes nothing, so a `safeguards_storage` in the same request isn't attached either. The same request can then be sent again with `transcripts_storage` left out. If Anthropic accepts that version, the workspace gets only `safeguards_storage` attached.